A firm's CRM data, portfolio data, financials, filings, and documents come in both structured and unstructured forms. Connecting them is the job of the knowledge graph capability in Hebbia, the financial services AI platform sold through the Claude Marketplace. In describing this capability, the marketplace listing makes the claim that the platform offers "the largest set of financial data integrations on the market."